`onSmartSummaryStateNotSupported()` is one of four callbacks that report the state of Smart Summary, Zoom's AI-generated meeting summary feature, in the Zoom Meeting SDK for Windows. It means the meeting doesn't support smart summary, and the account may not have the feature enabled. The other three state callbacks are `onSmartSummaryStateSupportedButDisabled`, `onSmartSummaryStateEnabledButNotStarted` and `onSmartSummaryStateStarted`. The Zoom plugin in Anthropic's knowledge-work-plugins repository shows the override like this:

```cpp
void onSmartSummaryStateNotSupported() override {
    // Meeting doesn't support smart summary
    // Account may not have the feature enabled
}
```